**Our setup notes mention `ANTHROPIC_GOOGLE_CLOUD_WORKSPACE_ID`, and I have no idea which Claude TypeScript client reads it. Can someone explain?**

That environment variable belongs to `AnthropicGoogleCloud`, the Anthropic TypeScript SDK's client for Claude Models on Google Cloud (Anthropic managed). The client is in beta, and this command installs it:

```bash
npm install @anthropic-ai/google-cloud-sdk
```

The variable supplies the workspace ID. As an alternative, pass `workspaceId` to the `AnthropicGoogleCloud` constructor.

Google Cloud has two Claude offerings, and their clients are distinct. `AnthropicVertex`, from `@anthropic-ai/vertex-sdk`, serves Claude Models on Google Cloud (Google managed). Since your notes name this variable, they point to the Anthropic managed offering and its `@anthropic-ai/google-cloud-sdk` package.